**Streaming plus structured output in Java: am I stuck parsing the JSON text by hand at the end?**

You aren't. With the Anthropic Java SDK, `MessageAccumulator` (the helper that builds Claude's final message from stream events) accepts a class, and `accumulator.message(BookList.class)` gives you the typed message for structured output. `BookList` stands for the class that describes your output.

```java
MessageAccumulator accumulator = MessageAccumulator.create();
try (StreamResponse<RawMessageStreamEvent> streamResponse = client.messages().createStreaming(params)) {
    streamResponse.stream().forEach(accumulator::accumulate);
}
var typedMessage = accumulator.message(BookList.class);
```

Feed the accumulator every event and read the stream to its end, just as you would for the plain `accumulator.message()` call, then pass the class. If the request goes through `client.beta().messages()`, the accumulator to use is `BetaMessageAccumulator`.